**Thinking summaries on Claude Opus 5.6**

Thinking summaries, the summaries of the model's reasoning, are delivered late on Claude Opus 5.6: each one arrives only once the reasoning has ended. An interface built on the Messages API that streams these summaries has two options. It can indicate progress by some other means, or it can swap the summaries for thinking titles, a beta feature. If your application goes through LiteLLM, or through any client that waits for text, raise its timeout.